The `type` key inside a Claude API request's `thinking` object selects the thinking mode, and the right value depends on which model receives the request. Fable and Mythos 5/5.1/5.2, Opus 4.6 and later, and Sonnet 4.6 and later use `"adaptive"`. Older models use `"enabled"`, paired with a `budget_tokens` number, shown as `N` here.

```typescript
// Fable / Mythos 5/5.1/5.2, Opus 4.6+, Sonnet 4.6+
thinking: {type: "adaptive"}

// Older models
thinking: {type: "enabled", budget_tokens: N}
```